Technicians at an elevator maintenance company live in a field app, and its developer is adding a push message with the supervisor's verdict on their asks for more Claude budget. She wants that push to be the only announcement. On Claude Enterprise, Anthropic by default emails a member when their spend limit increase request is approved or denied. The Spend Limits API lets her turn that email off on the call that records the decision, by passing:

```json
{ "suppress_notification": true }
```

It is accepted on both `POST /v1/organizations/spend_limit_increase_requests/{id}/approve` and `POST /v1/organizations/spend_limit_increase_requests/{id}/deny`, so both code paths need it. Any approve or deny call that omits it falls back to the default, and the technician gets the email. Both endpoints require an Enterprise Admin API key with the `write:spend_limits` scope.